# Questions from MCP SDK maintainers about the SEP-1730 tiering system

These answers describe SEP-1730, the Model Context Protocol (MCP) proposal created on 2025-10-29 that defined three SDK tiers. It is Final and kept as a historical record; the current specification governs today.

**Did tiering break existing SDKs?**
No. The proposal introduced no breaking changes, and existing SDKs continue to function. Maintainers opted in to classification at first, and a grace period let existing SDKs reach tier status.

**Why were there three tiers?**
Tier 1 ensures users a well supported, fully featured SDK. Tier 2 offers a clear pathway for SDKs that are improving. Tier 3 makes room for experimentation without barriers to entry.

**Weren't fixed deadlines too rigid?**
The community raised that concern. The time-based commitments stayed because they set clear expectations for users, set measurable goals for maintainers, and leave flexibility through tier progression.

**Why not publish a score, use a set of properties, or leave things informal?**
Percentage-based scoring was considered too granular and unable to capture qualitative aspects like support. A properties-based system risked confusing users with multiple overlapping properties. Having no formal system was rejected because the ad-hoc approach creates uncertainty for users.

**When were maintainers supposed to apply?**
The plan scheduled self-assessment and tier applications for Nov 14, 2025, after the simplified conformance test suite was to be finalized on Nov 4, 2025. Initial tier assignments were due before the November spec release. Full compliance tests and automatic issue tracking analysis for SDKs appeared in the plan without dates.